QuickDesign, a service for AI images, videos, ads and competitor ad research, ships two paths into the same backend. The CLI path is the `quickdesign` binary installed on the user's machine, and it works in Claude Code, Claude Desktop, terminals and scripts. The MCP path is a Remote HTTP MCP server at `https://app.quickdesign.io/api/mcp`, which works in claude.ai on the web, in Claude Desktop's connector UI and in any other MCP-aware client. No local binary is required for the MCP path.